A valid signature alone is not enough for an MCP server or gateway to accept the JWT that names an agent in self-hosted Claude Managed Agents. The token must come from your issuer URL, shown in `iss`, and be meant for this receiver's audience, shown in `aud`. Its time values must pass too, so `exp` has to be in the future while `iat` cannot be. Finally it must be marked as an agent token, with `agent+jwt` in the header's `typ` and `agent` in `token_use`.